Every request from a library-catalog assistant started failing with a 400 error after its developer added one line. The assistant uses Claude Sonnet 5.5 with `between_tools`, the setting that skips up-front thinking and is accepted at `high` effort or below. Hoping to show patrons the model's progress notes, the developer had added a `display` value next to `type`.

With `between_tools`, any `thinking` field other than `type` returns a 400 error. The valid setting is just this:

```text
thinking: {"type": "between_tools"}
```

Nothing more is needed. Notes that Claude Sonnet 5.5 writes between tool calls come back as progress-update `thinking` blocks when they run longer than a sentence or two, and under `between_tools` those blocks already contain their summaries. The fix is to drop `display` and have the client render each `thinking` block that has text.